**Q: I've been using the flashcards and outline tools in Anthropic's law-student plugin. Am I right that running exam-forecast affects what those do?**

Yes. In the law-student plugin of the claude-for-legal repository, the results of the exam-forecast skill feed three other skills. For outline-builder, the forecast weights inform decisions about outline depth, with more depth going to heavy topics. For flashcards, the topics that the forecast weights heavily get more cards generated. For irac-practice, the forecast topics serve as the subject areas for IRAC practice hypos, the hypothetical fact patterns used for practice. If a forecast marks a topic as heavy, that topic is meant to receive deeper outlining and additional cards.